**Q: What kinds of data can I actually get from viaNexus? I need old prices as well as live ones, plus earnings call text if possible.**

Both needs are covered. The viaNexus financial data marketplace, which is available to Claude through the viaNexus vAST listing, gives access to real-time and historical stock prices, and earnings transcripts are on its list too. The rest of the list consists of dividends, stock splits, IPOs, corporate actions, fundamentals, news, index data, estimates and global macro data. One condition applies: vAST, the technology behind the viaNexus MCP server, lets an agent query only the datasets that your subscription authorizes.